**Raw iterator, no helper: how do I know if Claude finished or ran out of room?**

*To keep memory low I call `messages.create()` with `stream=True` in the Claude API Python SDK. There's no final message to inspect, so I can't tell an `end_turn` from a `max_tokens` cutoff.*

Watch for `message_delta`. That event delivers message-level updates, and it contains both the `stop_reason` (why the response ended) and usage (token counts). Since the raw `stream=True` form does no final-message accumulation for you, `message_delta` is the place to read those two values.

```python
for event in client.messages.create(
    model="claude-opus-5-6",
    max_tokens=64000,
    messages=[{"role": "user", "content": "Write a story"}],
    stream=True,
):
    if event.type == "message_delta":
        print(event)  # contains stop_reason and usage
```

With the `messages.stream()` helper, `get_final_message()` gives you the assembled message with `stop_reason` and `usage` instead.